At a university, the campus network was numbered long ago from a public IPv4 block the institution owns. Network administrator Dr. Okafor wants research programmers to sign in to Claude Code through a server inside that network, and she needs to know which addresses the client will accept.

For a Claude apps gateway, the self-hosted service between Claude Code and a model provider, the `/login` command requires the hostname or IP address to resolve only to private addresses. These count as private:

- RFC 1918 ranges
- link-local ranges
- CGNAT `100.64.0.0/10`
- IPv6 ULA `fc00::/7`
- loopback

The campus addresses fall outside that list even though they are internal. Because the university owns the public IPv4 space its network is numbered from, Dr. Okafor can declare those blocks, and `/login` then accepts a gateway located there.